With every alert rule written and tested, a developer at a specialty coffee importer proposes dropping manual reviews of the link between Claude and the warehouse lot tracker. The dashboard has stayed green since launch.

A Claude Enterprise MCP tunnel needs more than Compliance API alerts. Check the tunnel's certificate authorities (CAs), which Anthropic uses to verify your proxy's server certificate, once after setup and then on a schedule:

1. Print the CA fingerprint of each install of the tunnel to get the list of CAs in use.
2. Compare those fingerprints with **Certificates** on the tunnel's page in **Organization settings > Tunnels**.
3. Resolve any listed CA that nobody can account for, working with an Owner.

The fingerprints come from your own installs, so the comparison tests what the tunnel trusts against what you actually deployed.